**Q: Which processes have to be running when I launch the openshell-policy demo, and whose credentials does it use?**

For the `openshell-policy` demo in anthropics/claude-quickstarts, first configure the gateway with `make openshell-settings`, which turns proposals on, gateway auto-approval off and OCSF JSON on. Then leave three services running, each in its own terminal:

```sh
make dispatcher
make reviewer
make audit
```

The dispatcher is the `openshell` quickstart's poller and `on-work.sh`, with `dispatcher/hook.sh` deciding each session's policy. The reviewer decides every rule an agent proposes, proof first and then the review mode. The audit service collects every sandbox's denied decisions and its allowed ones, which are the evidence that promote and shrink use to produce `policy.yaml` diffs. Finally, `make demo` creates two sessions with your own credentials, from `ant auth login` or `ANTHROPIC_API_KEY`.